AdisInsight is a connector listed in the Claude marketplace on claude.com. Its listing summarizes it as "Pharmaceutical drug & clinical trial intelligence," meaning information about drugs, their development pipelines and the clinical trials connected to them. Springer Nature powers the database behind it. To install AdisInsight, a user follows the "Add to Claude" link on the marketplace listing, which opens in a new tab.